**Can session creation and outcome definition be a single request in Claude Managed Agents? We have Python, Java and C# clients.**

Yes. Put a single `user.define_outcome` event, the event that sets the result to work toward, in the create request's initial events parameter. That one call creates the session and starts work on the outcome. The parameter is `initial_events` in Python, `initialEvents` in Java and PHP, and `InitialEvents` in C# and Go. In Python, with an existing agent and environment and a markdown string `RUBRIC`:

```python
session = client.beta.sessions.create(
    agent=agent.id,
    environment_id=environment.id,
    initial_events=[{
        "type": "user.define_outcome",
        "description": "Build a DCF model for Costco in .xlsx",
        "rubric": {"type": "text", "content": RUBRIC},
    }],
)
```

Managed Agents is in beta under the header `managed-agents-2026-04-01`.